**Q: I'm new to administering Claude Desktop on 3P. Users want to upload their own skills and plugins. Can the app check them for anything unsafe first?**

Turn on `skillScanningEnabled`, a boolean available in Claude Desktop on 3P (third-party mode) since version 3.1623.0. The app then runs a security scan on each skill or plugin that a user creates or uploads, before it can be used. Items that fail the scan are blocked, and an item judged possibly unsafe becomes usable with a caution.

How well the scan catches unsafe skills and plugins depends on your organization's model. Scan tokens count toward the user's usage and token limit. Coverage also has gaps: for example, marketplace plugins and anything saved before you enabled the key are not scanned.